A Slack workspace can become disconnected from Claude Tag, and its data can be deleted, when someone uninstalls Claude's Slack app. Claude Tag read-only mode leaves that action permitted. What the mode does refuse is the claude.ai route: a person, even an organization owner, can't disconnect a workspace or an Enterprise Grid there while it's on. Claude Enterprise organizations are the only ones with the Claude Tag API, which is in beta.